**Q: I just became an Owner of our Claude Team organization. Where do I see the details of one particular plugin we've added?**

Go to **Organization settings** and open the **Inventory** tab of **Plugins & skills**, or the **Plugins** page if your settings use that layout. Selecting a row in the table opens that item's page. This works on both Team and Enterprise plans.

For a plugin or skill your organization uploaded or syncs, the page shows three things:

* Its availability, meaning whether members can see or install it, plus any group settings
* What the item connects to
* Its versions, each listed with the date, the person who added it, and how it arrived, such as a GitHub push or an upload